A developer who wants Claude to reach a service that another company has made available over the MCP protocol can connect to that company's deployed server using the Anthropic MCP connector API. Several companies operate deployments of this kind. On the Claude Platform they are called remote MCP servers, and the company runs the server while the developer makes the connection from the Claude API.